Priscilla writes onboarding notes for new hires. The notes say to install one Claude Code plugin and let it bring along everything it needs, but two of the plugins it relies on never arrive.

Both fall under limits on automatic dependency installation. Claude Code never installs a dependency whose plugin source is of the `command` type itself. It also never runs a dependency's `headersHelper`, a setting in that dependency's marketplace entry. One of Priscilla's missing plugins has a `command` source, and the other's marketplace entry sets `headersHelper`.

The fix is the order of steps. Users install the `command`-source dependency, and any dependency whose marketplace entry sets a `headersHelper`, before they install the plugin that depends on them. Priscilla rewrites the notes to list those two installs first.